**Q: Which tools is hookify's list command permitted to use?**

Three: Glob, Read and Skill. The `/hookify:list` command, part of the hookify plugin in Anthropic's claude-plugins-official repository, declares them in its frontmatter, the block of settings at the top of the command file:

```
---
description: List all configured hookify rules
allowed-tools: ["Glob", "Read", "Skill"]
---
```

The description, "List all configured hookify rules", states the command's purpose. Its steps use Glob to find the rule files in the project and Read to open each one. The command also begins by having Claude load the `hookify:writing-rules` skill so that it understands the rule format.